**Symlink handling in the Claude Code permission check**

Claude Code's permission check examines two paths whenever a file path that Claude requests goes through a symlink. One is the path as Claude requested it, and the other is the file that the path resolves to once the link is followed. This handling covers symbolic links on macOS, Linux, and Windows. On Windows it also covers directory junctions.